A provisioning script at a biotech startup crashed halfway through connecting Claude's tools to a list of Slack channels. Its author, Wen, can't tell which channels were finished and wonders what happens if she reruns the script from the top.

The script calls Attach Bundle in the beta Organization API. That endpoint attaches a Claude Tag Bundle, the object that holds Plugins, repositories, credentials, and domains, to a Slack channel or a Slack workspace:

```
POST /v1/organizations/claude_tag/bundles/{bundle_id}/targets
```

The attachment is represented by a Bundle Target. When the Bundle is already attached to the channel or workspace named in the request, Attach Bundle returns the existing Bundle Target. For the channels that the first run completed, Wen gets back the Bundle Targets that are already there, so she doesn't need to work out where the crash happened before attaching again.